Six months after Anthropic listed her property-maintenance integration, Fatima's team is preparing a big release. It adds a tool, rewrites several descriptions, moves to a new API endpoint, and changes how long data is kept. She asks whether they can simply ship it.

The Anthropic Software Directory Policy requires notice. After Software is included in a Directory, developers must notify Anthropic of material changes to functionality, tool or capability descriptions, data practices, or connected endpoints. Her release touches all four categories, and material changes may be subject to re-review.

Other duties apply alongside this one for developers of listed Software such as Model Context Protocol servers, Skill folders, and plugins. They must agree to the Software Directory Terms, follow the design guidelines Anthropic publishes for Software, maintain their Software, and address issues within reasonable timeframes.